A 70,000-token prompt that drops to 25,000 after context editing has saved 45,000 tokens, and the Claude API token counting endpoint supplies both numbers when it is called with `context_management` (beta header `context-management-2025-06-27`). The smaller, post-edit number is `input_tokens`, and the pre-clearing number is `context_management.original_input_tokens`. With the Anthropic Python SDK, where `response` comes from `client.beta.messages.count_tokens`, subtract one from the other:

```python
print(f"Original tokens: {response.context_management.original_input_tokens}")
print(f"After clearing: {response.input_tokens}")
savings = response.context_management.original_input_tokens - response.input_tokens
```